A misbehaving MCP client or server could keep a request alive by reporting progress over and over, if each report restarted the timeout clock. The Model Context Protocol (MCP) 2026-07-28 specification does permit (MAY) restarting the clock when a progress notification for the request arrives, as it suggests real work is under way. The safeguard is the maximum timeout, an upper bound that implementations SHOULD enforce at all times, however many progress notifications come in.